Support leads at a point-of-sale software company read only the first line of each crash-report verdict. Even so, the developer's prompt tells the Claude agent to finish with a multi-part write-up, on the theory that a fuller report is a more accurate one.

Anthropic measured that theory with a small bug-report triage agent on an earlier Claude model. It tried three final-answer instructions, three runs each, with the same model and tools. A one-line format cost $0.49 USD per run, the original two-line format $0.57 USD, and a memo with six headed sections $1.40 USD. All three scored 78% to 85% correct, within run-to-run noise of each other.

Answer format changed the cost far more than the accuracy. The developer should rewrite the final-answer instruction to request the single line that support leads read, and drop the sections that only look thorough.